A test has started failing and the developer has the error output but not the cause. Pasting that error into a prompt and adding "Find the cause and fix it." hands over the investigation, and a proposed fix comes back. This pattern, in which the person reports what is going wrong and Claude works out why and suggests the repair, is the primary workflow in Claude Code.